**When a blocked command produces a prompt**

Not every command blocked in Claude Code leads to a prompt. Version 2.1.353, released December 18, 2026, made a stated reason for the block the condition for one to appear. When it did appear, the user could read Claude's own description of the command in it. These improvements applied to the prompt shown after auto mode blocks a command.